The `stakeholder-summary` skill, from the commercial-legal plugin in Anthropic's claude-for-legal repository, includes a table that turns legal findings into business language. "Liability capped at 12 months fees" becomes "If they break something, the most we can recover is a year's worth of what we paid them." The finding "No termination for convenience" becomes "Once we sign, we're locked in for the full term — we can't just cancel if we stop using it." Both translations speak from the side of the customer buying from a vendor.